**What `agent.custom_tool_use` asks of the client**

Receiving `agent.custom_tool_use` from a Claude Managed Agents session means the agent invoked a custom tool, which is a tool whose calls the client runs and answers. The event's arrival alone is not the go-ahead. It includes an `evaluated_permission` field, and the client reads that field to see whether to run the call and send back a `user.custom_tool_result` event. That result goes to the session through `POST /v1/sessions/{id}/events`.